**Normally I let Terraform replace tainted resources. Any reason to treat a tainted grant in Anthropic's Cloud Storage setup file differently?**

Yes. When the plan for a customer-owned storage bucket on Google Cloud Storage (Enterprise Frontier Safeguards, beta) says that a grant "is tainted, so must be replaced.", don't apply that plan. Check first whether the grant is in Google Cloud, then pick a path:

- **It's there:** run `terraform untaint` with the grant's address.
- **It isn't:** run `terraform state rm` with the grant's address, and apply again.

Related to this, never run `terraform taint` or `terraform apply -replace=...` on a grant yourself. Changing what the setup file created can lose data or end Anthropic's access to your bucket.